A freelance developer is building an attendee portal for a book festival held on Zoom Events. A ticket holder picks a reading from the schedule, and the developer needs the credential tied to joining that particular session. The Zoom Events API exposes it as a ticket session join token, retrieved by Event ID and Session ID. The partner-built Zoom plugin for Claude lists the call under the Sessions tag:

```
GET https://api.zoom.us/v2/zoom_events/events/{eventId}/sessions/{sessionId}/join_token
```

Its operation ID is `getSessionJoinToken`. The portal fills `{eventId}` with the festival's ID and `{sessionId}` with the chosen reading's ID, and both values appear in the path. Zoom defines scope names per operation, so the developer confirms the exact scopes on the API Hub page for this call before implementing it.